Deleting a Claude chat clears only the cloud browser belonging to that chat. It leaves Claude Duet's browser and the built-in browser in Claude for Mac untouched, and it doesn't remove a saved login, the stored website username and password Claude uses to sign in for you. To end a website session, ask Claude to sign out, or take control of the browser and sign out yourself. Saved logins are a beta feature with a gradual US rollout on Pro, Max, and Ultra plans.